`inline` names the form that `SessionThread.agent` takes in Claude Managed Agents (beta) when the thread's agent was defined by a dynamic workflow or by the coordinator, the agent that delegates work within the session. The value is the session agent's config with three fields removed (`id`, `version` and `multiagent`) and three fields that belong to the defined agent itself (`name`, `description` and `system`).